The `examples/` directory is common to all eight Anthropic SDK repositories: `anthropic-sdk-python`, `anthropic-sdk-typescript`, `anthropic-sdk-java`, `anthropic-sdk-go`, `anthropic-sdk-ruby`, `anthropic-sdk-csharp`, `anthropic-sdk-php` and `anthropic-sdk-rust`, each under `https://github.com/anthropics/`. It contains programs that can be run, written for that repository's language. The contents are not identical everywhere: the refusal-fallback examples appear in every repository except the Rust one.